Someone who wants to research an account or a contact, see which buying signals have appeared, or look through activity history can do so by asking Claude in plain words. The Claude marketplace entry that offers this describes the three tasks as happening "all through natural language". The plugin behind that entry is the Common Room connector, whose tagline is "Your GTM Copilot".